To have Claude users discover an MCP server inside Claude, the developer needs an Anthropic Directory listing; listings elsewhere, the open MCP Registry included, don't provide that visibility. Without a listing, people can still add the server as a custom connector by entering its URL, but it gets no in-product discovery and Claude never suggests it. The step that makes the server appear in Claude products is submitting it through the directory submission form, after which Anthropic reviews it for listing.